A consulting firm runs a chat bot that announces plugin access changes in its Claude Enterprise organization. An admin changed the baseline access for a whole collection of forty plugins, and the bot stayed silent. It watches each plugin's modification time and per-plugin events.

The collection is a marketplace, and the admin changed its default installation setting, `default_installation_preference`. In the Plugins API (Claude Enterprise only) that is `POST /v1/organizations/plugin_marketplaces/{marketplace_id}`. Such a change is recorded as a single `marketplace_updated` event. No per-plugin events accompany it, and no plugin's `updated_at` moves, even though plugins without their own organization-wide setting now report the new default.

The bot should watch for `marketplace_updated` too. When one appears, it can read the current default with `GET /v1/organizations/plugin_marketplaces/{marketplace_id}`, using an Enterprise Admin API key with `read:plugins`.